**I send an event to a Managed Agents session and get one span. Shouldn't the whole session be in there?**

*OpenTelemetry is set up with the Anthropic SDK, and I expected the trace to follow everything that happens after my event lands.*

That span is what SDK tracing provides for the call. The Anthropic SDK traces the requests your code sends, and sending an event to a session is one such request. The session itself, and the agent's work inside it, belong to API tracing, which you set up separately for observability into the Claude API.

The Python, TypeScript, and Go SDKs also trace tools run by their session tool runner. SDK tracing of Managed Agents is listed for the Claude API, Claude Platform on AWS, and Claude Models on Google Cloud (Anthropic managed).